**How the Anthropic SDK gets a fresh identity for an Idira SWA workload**

Idira's Secure Workload Access (SWA) issues each workload a JWT-SVID, a short-lived JSON Web Token that carries the workload's SPIFFE ID. Workload Identity Federation (WIF) exchanges the JWT-SVID for an Anthropic access token, which the workload uses on the Claude API. Because access tokens expire, the SDK needs a current JWT-SVID more than once, and SWA setups supply it in one of two ways.

*From a file.* The spiffe-helper program fetches a JWT-SVID from the SWA Agent, writes it to a file, and replaces it before it expires. A Python workload passes nothing to the constructor:

```python
import anthropic

client = anthropic.Anthropic()
```

The client takes the federation IDs from environment variables and finds the JWT-SVID through `ANTHROPIC_IDENTITY_TOKEN_FILE`. Whenever a new access token is needed, the SDK opens that file again.

*From a function.* A token provider is a function that fetches the JWT-SVID from the SWA Agent. In Python, it goes in the `identity_token_provider` argument of `WorkloadIdentityCredentials` and returns the token string, `svid.token`. The SDK calls it each time it needs a new access token. This approach keeps the JWT-SVID in memory, but it depends on a third-party SPIFFE library and isn't available in every language.

The two approaches therefore share a trigger: the need for a new access token causes either a reread of the file or a call to the function. The federation rule, which decides which identities are accepted, has a `token_lifetime_seconds` field that limits how long those access tokens last, for example `600`. The same rule should hold the full SPIFFE ID in `subject_prefix`, with `*` used only if part of the ID changes.